# Design note: why Claude Code can fail on encrypted web search content

The Claude API offers a hosted web search tool, and its results include encrypted fields that only the API can read. When a request replays content that the API can't decrypt, for instance content produced for a different organization, the API refuses the whole request with a 400.

In Claude Code the refusal takes one of four forms:

```text
API Error: 400 ... Invalid `encrypted_content` in `search_result` block
API Error: 400 ... Invalid `encrypted_index` in `text` block
API Error: 400 ... Failed to decrypt web search result content
API Error: 400 ... Invalid `encrypted_stdout` in `encrypted_code_execution_result` block
```

The first three say that the conversation history holds hosted web-search content the API can't decrypt. The fourth refers to something one step removed: the output of a hosted code execution program that read search results, which the API also encrypts.

## Where the blocks come from

Claude Code's built-in WebSearch tool is distinct from the API's hosted tool in how results are recorded, since it keeps them as plain text. Encrypted blocks in a Claude Code conversation usually come from a proxy or LLM gateway, a service between Claude Code and the API, that ran hosted web search on its own. Anyone running behind such a service should report the error to its operator.

## What the user has to do

From v2.1.282, Claude Code retries the three web search wordings automatically, but `encrypted_stdout` has no such recovery and reaches the screen. Two commands remove the offending content, and they also apply when a web search wording persists:

- `/rewind` steps back to a checkpoint that precedes the turn that added the content.
- `/clear` begins a new conversation that doesn't carry it.